`mcpServers` entries come in two forms in the egress policy of the Helm chart for a Claude Enterprise MCP tunnel: labels with a namespace and port, or a CIDR with a port. The list lives at `networkPolicy.egress.mcpServers`. Its first entry ends the default rule that allows pods in the release's namespace, so list the MCP servers in that namespace too.

```yaml
networkPolicy:
  egress:
    enabled: true
    mcpServers:
      - {labels: {app: docs-mcp}, namespace: docs, port: 8080}
      - {cidr: 10.0.12.7/32, port: 9000}
```